**`/invite @Claude` in Claude Tag**

A Slack member adds Claude to a channel by running this command there:

```
/invite @Claude
```

Slack records an invite as the action of the member who sent it, so the audit log attributes the join to that person. The **Add to channel** and **Approve and post** buttons in Claude's direct messages work differently: Claude performs those joins with its own `channels:join` permission, and the log shows the Claude app with no inviter. Admins who want each join tied to a person ask members to use the command rather than the buttons.